**Seeing what needs you first after time away**

Returning from a break, you can get a single list covering all the activity in your personal Slack channel while you were gone, ordered by what needs your attention first. The same message turns the channel's paused scheduled posts on again. Post it to Claude Tag, Claude in Slack, in the channel that covered for you:

```text
@Claude I'm back. Turn this channel's scheduled posts back on, and post one list of what needs me first, in priority order, built from what happened here while I was away.
```